**Q: Since SEP-2127 names commit `526201bb`, I'm pinning my Server Card implementation to that snapshot. That's the approved version, right?**

It is the reviewed version, but not the one to build against. Snapshot `526201bb` of the `experimental-ext-server-card` repository captured the contract considered during review of SEP-2127, the MCP Server Cards proposal created 2026-01-21. Now that the SEP is Final, implementers should follow the current, versioned extension specification rather than that historical snapshot.

The rules for change come from SEP-2133, which governs Model Context Protocol extensions. Extension maintainers may evolve the specification independently, provided they preserve backward compatibility. A breaking change requires a new extension identifier, so an incompatible revision cannot ship under the existing one.